For a planned ledger of verified access records, a developer at a pet-insurance startup sketches a lookup table mapping each record to the format it was stored in. He also froze his checking tool at an old release long ago.

His effort is in the wrong place. The Access Transparency transparency log (beta) on Claude Platform stores each event as a leaf, and a leaf entry's first byte is its leaf version, which says what set of fields the leaf commits to. One log can mix versions, and nobody has to track them per event.

What matters is the `axt-verify` release: it must rebuild the newest version that the log writes. A release that cannot rebuild a version fails every event whose leaf has it, with exit status `1` and an inclusion proof that does not reproduce the signed root hash.